In a tax-free shopping refund kiosk built on Claude Opus 5.6, supervisors see the model's reasoning and travelers don't. The developer worries that the two groups get different answers or different costs, and notices that simple questions show supervisors no reasoning at all.

The setting involved is `display`, inside the Messages API `thinking` field. It decides only which text the thinking blocks hold. What Claude generates, what is billed, and the signature are unaffected, and the value can change from one request to the next. Supervisor requests can send:

```json
{"type": "adaptive", "display": "summarized"}
```

Traveler requests can send `"omitted"`, which leaves the blocks empty. The missing reasoning on simple questions is expected: with adaptive thinking, Claude Opus 5.6 determines whether to think, and when it skips thinking no block comes back, whatever `display` says.